Suppose you began some work by launching Claude Code on your own and now want Claude to coordinate it. You can bring that work in whether it came from a cloud session you started or from a session in your terminal or IDE. Terminal and IDE sessions that you start are not themselves part of any project. The destination is a Claude Code project, part of Projects, in public beta for Pro, Max, Ultra, Team, and Enterprise plans.